**Silence reminders as turn-scoped system messages for Claude Sonnet 5.5**

A turn-scoped system message (in beta) can carry a one-turn reminder that prompts Claude Sonnet 5.5 to update the user during a long tool-calling turn. The harness, meaning the developer's code that runs the tool loop, counts consecutive tool-calling steps that send the user no text or progress update. After several in a row, five for example, it appends the reminder after the latest tool results:

```text
The user hasn't heard from you in a while: say in a few words what you're doing, then continue.
```